**`/policy-lookup` and `/people-report`**

`/policy-lookup` and `/people-report` are two of the slash commands in Anthropic's HR Plugin, a people operations plugin for Cowork and Claude Code. `/policy-lookup` finds and explains company policies, including PTO (paid time off), benefits, expense, travel and remote work policies. `/people-report` generates reports on headcount, attrition, diversity or org health. Each is an explicit workflow that the user invokes.